The spending dashboard for a houseplant-care chatbot still shows the old dollar figures a week after the team moved from Claude Fable 5.1 to Claude Fable 5.2. The rates were typed into a config file and never updated.

Claude Fable 5.2 has its own list prices on the Claude API. Per million tokens, input costs $8 USD and output costs $40 USD. Prompt caching, which stores a repeated prompt opening so later requests can reuse it, adds three rates: $10 USD to write to the 5-minute cache, $16 USD to write to the 1-hour cache, and $0.20 USD to read.

The fix is to store those five numbers under the model's name and apply them to the token counts in each response's `usage` fields. The Claude Fable 5.1 launch rates they replace were $10, $50, $12.50, $20, and $0.25 USD in the same order.